**Five minutes for a first response, one retry after a 400**

One retry is what Claude Code 2.1.347 makes after an unexplained 400 error behind a gateway or on Bedrock, Vertex or Foundry; after that, optional API features stay off until you run `/clear`. Five minutes is where the same release ends the wait for a first response on those platforms and on custom base URLs, in place of the earlier 5 to 6. A longer wait is possible by raising `CLAUDE_STREAM_IDLE_TIMEOUT_MS`.